**Fixing a noisy or quiet digest in regulatory-legal**

A digest that carries too much, or too little, can usually be corrected in the plugin's configuration. The likely candidates are the settings adjusted most frequently: which regulators are on the watchlist, how the materiality threshold sorts developments into immediate, digest and FYI, and how often feeds are checked (the check cadence). This guidance is the claim of `/regulatory-legal:cold-start-interview`, the setup skill of the regulatory-legal plugin in Anthropic's claude-for-legal repository.